**Conversation, grade and judge reasoning in one place**

Why did the judge give this response that score? Answering means seeing what the Claude-powered app was told, which tools it called, what came back, what it finally said, and how the judging model explained its grade. The build-eval workflow gathers all of it per case. Files belonging to the case show up too, provided the `attachments` slots hold them. The place to click is the Transcripts tab in the full viewer of `report.html`.